**Questions and answers: when Claude asks before acting in Microsoft 365**

*Which actions trigger a confirmation on a work or school account?*
With Claude's Microsoft 365 connector in chat and Cowork, the default outside "Automatically approve" mode is a confirmation each time Claude does one of these things: sends or forwards an email, sends a Teams message, creates, changes, deletes or responds to a calendar event, or sets an automatic reply. On Free, Pro, Max and Ultra plans, choosing Always allow for one of these tools lets Claude use it without asking each time.

*And on a personal Microsoft account?*
In chat, outside the "Automatically approve" and "Skip all approvals" modes, Claude asks before sending, creating, changing, moving or deleting anything. Searches and reads need no confirmation. Each tool can be changed under Tool permissions.

*What changes in "Automatically approve" mode?*
For both account types, these write actions can run without asking you. Two things can still stop them: an automated check that flags the action as risky, or an approval requirement from your organization. The check can miss risky actions.

*How do I keep approval in my own hands?*
Use Manual, or set the tool's permission to "Always ask" if that option is available.

*Can an action on a work or school account run with nobody being asked?*
Yes. If your admin sets one of these write tools to Always allow, Claude may use it without asking anyone first. That applies in "Automatically approve" mode and in some scheduled tasks. A cloud scheduled task set to "Automatically approve" is one example, and a Claude Code routine is another.